The "@" mention in the CLI application built in the Claude Academy course "Introduction to Model Context Protocol" marks a request for an MCP resource, which is information an MCP server exposes for use in prompts. When a user types something like "What's in the @...", the application code recognizes the input as a resource request. It then sends a ReadResourceRequest to the MCP server, which replies with a ReadResourceResult holding the content.